"Analyze client conversations, patterns, and insights" is the one-line summary attached to a Claude marketplace entry aimed at the work of financial advisors. A person who wants that capability in Claude can follow the entry's "Add to Claude" link. The entry belongs to Zocks, and its address is claude.com/marketplace/plugins/zocks, under the plugins path of the marketplace.